Before a Claude Managed Agents session can use persistent memory, a memory store (public beta) has to exist, and creating one yields the `memstore_...` ID that identifies it. The method name depends on the SDK language. Go developers call `client.Beta.MemoryStores.New(ctx, ...)`, and TypeScript developers call `client.beta.memoryStores.create({...})`. Python code passes a name and a description to `client.beta.memory_stores.create` and reads the ID from `store.id`:

```python
store = client.beta.memory_stores.create(
    name="User Preferences",
    description="Per-user preferences and project context.",
)
```